**Briefing: safeguards on TRES settings changes**

Changes to TRES Finance configuration are made with GraphQL mutations, the write operations of the TRES MCP GraphQL API. The tres-settings-management skill, one of the skills in the TRES Finance plugin for Claude Code, places three controls around them.

**Current values come first.** Claude is told always to fetch the existing value of each setting it is about to change and to show the user a clear before/after comparison.

**Nothing is written without consent.** Every mutation needs explicit approval. The required sequence is a summary table with the columns Setting, Current Value and New Value; the question "Shall I apply these changes to {orgName}?", where `{orgName}` is the organization's name; execution only after the user confirms; and finally a display of the confirmed result taken from the mutation response.

**Six settings carry a warning.** The skill flags these as potentially dangerous:

| Setting | Why it is flagged |
|---|---|
| `costBasisStrategy` | A mid-period change can cause recalculations across the entire org |
| `disableAutoCommit` | Stops all automatic data processing |
| `skipCostBasis` | Disables cost basis entirely |
| `commitStrategy: SKIP_ALL` | Fully disables a platform's data pipeline |
| `enableMultiEntity` | A structural change that is hard to reverse |
| `allowShort` | Enables short positions in cost basis |

Two entries halt processing at different scales. `disableAutoCommit` stops automatic processing altogether, while setting `commitStrategy` to `SKIP_ALL` shuts down the pipeline of one platform, such as a single blockchain or exchange.